`client_assertion` carries a JWT from your identity provider in Claude Platform OAuth (beta). It travels in the body of each `POST` to the pushed authorization request (PAR), token, and revocation endpoints, beside two companions: `client_id`, which stays mandatory even when an assertion is present, and a fixed `client_assertion_type`.

```json
{
  "client_id": "YOUR_CLIENT_ID",
  "client_assertion_type": "urn:ietf:params:oauth:client-assertion-type:jwt-bearer",
  "client_assertion": "JWT_FROM_YOUR_IDENTITY_PROVIDER"
}
```

A confidential client has a second option, which is to drop both assertion fields and send `client_secret` in the body.